**Building a coding agent on Claude Opus 4.8. Which effort level first?**

Begin with `xhigh`. The effort parameter trades Claude's intelligence against token spend, and on Claude Opus 4.8 the `xhigh` (extra high) level is the best setting for most coding and agentic use cases.

For other work where intelligence matters, treat `high` as the floor. That level balances token usage with intelligence, and it's the recommended minimum for most intelligence-sensitive use cases on this model. From those starting points, you can try the remaining levels (`max`, `medium`, and `low`) to tune token usage and intelligence further.